Owen administers the bookings database for a chain of fitness studios. Staff want Claude to answer questions about class attendance in Slack, so he plans to hand over the database's host and port, or failing that an SSH login to the server.

Neither route can be connected when Claude Tag runs in an Anthropic-hosted environment. There, Claude's traffic goes through Agent Proxy, which carries HTTP and HTTPS only. A service reachable solely over another protocol, such as SSH or a database's native wire protocol, is out of reach.

Owen's way forward is to put an HTTP API in front of the database and connect that API instead. It must accept traffic from the internet. If he restricts it by source IP, he adds Anthropic's outbound IP addresses to its allowlist.